`.list()` and `.archive()` work alike on two Workload Identity Federation resources in the Anthropic Python SDK: service accounts (`svac_...`) and federation issuers (`fdis_...`). The list call accepts `limit`, and its result can be looped over with `for`. The archive call takes the resource ID and returns the object with its `archived_at` field. Both are Claude Admin API calls that need an `org:admin` token.

```python
import anthropic

client = anthropic.Anthropic()
for service_account in client.organization.service_accounts.list(limit=20):
    print(f"{service_account.id}: {service_account.name}")

issuer = client.organization.federation.issuers.archive(
    "fdis_01ABCDEFabcdef0123456789XY"
)
print(f"archived_at: {issuer.archived_at}")
```